An agent that works through research, drafting and review phases can condense its large tool results at each boundary and leave the existing messages untouched, byte for byte, in between. The Claude API prompt cache then goes cold once per cleanup, not once per turn. This is client-side pruning at natural boundaries, and it holds as described only for Claude models without the preserved-thinking check; on models with that check, rewriting earlier turns invalidates the later thinking blocks.